**Two facts about `sessions.create()` in Claude Managed Agents**

In Claude Managed Agents, Anthropic's hosted agent product, each run of an agent is a session, and `sessions.create()` is the call that makes one. The call resolves the resources attached to the session, such as a `github_repository` mount. If a mount is bad, the error comes back at this point, before the run has spent any tokens. The call has a limit that is worth remembering: it does not itself provision the sandbox, the container where the agent's tools execute.